**Q: Is there a rule of thumb for which Claude model can advise which?**

Yes. In the Claude API's advisor tool (beta), an executor model does the work and consults an advisor model for strategic guidance. The general rule sets two bars: the advisor should be no less capable than the executor, and no less capable than Claude Sonnet 4.6.

Treat that rule as orientation only, because every executor has its own exact list of accepted advisors. A Claude Fable 5.2 executor accepts just two advisors, while a Claude Sonnet 4.6 executor accepts 17. Check the list for your executor rather than guessing from model names, since an invalid pair returns a `400 invalid_request_error`.